The tasks pane in Claude Code Desktop, the Code tab of the Claude desktop app, shows what a session has running. Opening it lets you watch two things: the session's subagents and its background commands. A session here means a conversation with Claude about your code. Pro, Max, Ultra, Team, and Enterprise subscriptions give access to the Code tab.